When replies from the Claude API need a particular format, tone or structure, showing Claude what is wanted ranks among the most dependable methods of getting it. A handful of carefully written examples in the prompt makes results more accurate and more consistent on current Claude models, a group that includes Claude Haiku 4.5 and the Claude 4.6 and later models. This method goes by two names, few-shot prompting and multishot prompting.